**The Code tab of Claude Desktop with Amazon Bedrock**

The **Code** tab of the Claude Desktop app can use Amazon Bedrock once the app itself has been configured for it. Who does that work depends on who installed the app. If your organization installed Claude Desktop, ask your administrator to configure it for Amazon Bedrock. If you install Claude Desktop yourself, follow the single-machine setup steps and enter the connection and model values for Amazon Bedrock.